Only usage authenticated against your Claude Console organization shows up in Claude Code Analytics API results. Within that scope, records can be split by account type, where the possible values are `api` and `subscription`, found in `customer_type`. A second field reports `enterprise` or `team` as the subscription accompanying the usage and holds `null` if no subscription type exists; that one is `subscription_type`, so a parser needs to accept a null value there.